A senior partner reads the top of a portfolio review, sees that trades were drafted, and wonders why the summary says nothing about whether they are worth making. That silence follows the portfolio-rebalance-review skill in Anthropic's Claude for Financial Advisors plugin. When Step 4 of the skill has produced a draft rebalance plan, the Executive Summary says that the plan follows and which sleeves it addresses, a sleeve being a part of the allocation such as Fixed Income. It says nothing about how well the changes would work or what they would cost. The tax impact summary appears further down with the plan, which is a draft for the advisor to weigh. The summary is written for the advisor, and the skill says that any of it shared with a client should be run through /compliance first.